Managing batches, files, skills or Claude Managed Agents resources in Claude Models on Google Cloud (Anthropic managed) falls under creating and changing workspace resources, and so do sending messages and counting tokens. The read-only `roles/claude.viewer` role doesn't reach that far. The predefined IAM role that covers these actions, on top of everything the viewer role permits, is `roles/claude.user`, displayed as Claude User and granted at the project level.